No single set of plugins can serve every legal practice, Anthropic said, which is why it presents plugins and skills for Claude as open protocols that others can build on. Thomson Reuters, Lawve AI, Legal Quants and Box were among the early contributors, having shipped their own style conventions, plugins and skills by the time of the legal industry release. Lawvable and Legal Quants are where builders can browse community-maintained skills, while the route for a partner wanting to submit a connector or skill is the Directory.